**Planning memo: can our browser agent upgrade from Claude Opus 5.5 everywhere at once?**

*Current state.* Our agent uses Claude's browser use tool, through which Claude reads and acts on webpages in a browser we operate. We deploy it with Claude Opus 5.5 on Amazon Bedrock (bedrock-runtime), Claude Platform on AWS, and Microsoft Foundry (hosted on Azure). Browser use is Available via the Messages API on each, but support is set model by model and varies across the platforms.

*Option A: Claude Opus 5.6.* Both AWS platforms list it for browser use. Foundry (hosted on Azure) does not; its Opus entries are Claude Opus 5.5, Claude Opus 5, and Claude Opus 4.8. This option splits the fleet, with the Azure deployment staying on Claude Opus 5.5.

*Option B: a Claude Fable model.* Claude Fable 5.2, Claude Fable 5.1, and Claude Fable 5 support browser use on bedrock-runtime and on Claude Platform on AWS. No Fable version appears for Foundry (hosted on Azure), so the split is the same, and here it crosses model families.

*Option C: stay uniform.* A single model for all three deployments has to come from this group of seven:

- Claude Opus 5.5, Claude Opus 5, or Claude Opus 4.8
- Claude Sonnet 5.6, Claude Sonnet 5.5, or Claude Sonnet 5
- Claude Haiku 5.5

Version numbers don't predict membership: Claude Sonnet 5.6 is in the group and Claude Opus 5.6 is outside it.

*Proposal.* Make the model a per-platform setting. Trial Claude Opus 5.6 on the two AWS deployments and leave Claude Opus 5.5 in place on Foundry (hosted on Azure).